Fishing-charter captains using a trip-planning app want its agent to read today's harbor notices from the web. The developer, who builds on AWS, has been pasting search results into prompts by hand.

In Claude Managed Agents on Amazon Bedrock (beta), the agent toolset's web search and web fetch are not available. Search can come through MCP tools, which Amazon Bedrock AgentCore Gateway supplies to agents. AWS's Web Search Tool is among them, and AWS describes it on its "Add tools and skills" page. On this platform an MCP server is an AgentCore Gateway, named by ARN and not by URL.

Two things control access to a gateway's tools: the IAM role that the session runs as, and the gateway's own authorization. If the agent can't use the search tool, the developer should look at both.